**Q: I flip through permission modes with Shift+Tab in Claude Code. Using a screen reader, how do I know which one I ended up in?**

Claude Code tells you, provided its opt-in screen reader mode is on. When you cycle permission modes with `Shift+Tab`, it announces the mode you land on, for example `[plan mode on]` or `[accept edits on]`. The announcement is printed a single time and isn't repeated on later redraws. There is one known limitation: Claude Code doesn't announce a permission mode change that you make with a command, such as entering plan mode with `/plan`.